Same folder, same terminal, same stack name: those stay constant while you deploy an Amazon S3 bucket for Enterprise Frontier Safeguards (beta) customer-owned storage with CloudFormation. Save the file in an empty folder and, from there, verify that the account shown is the one for your bucket:

```bash
aws sts get-caller-identity
```

Then use that terminal for the prefilled deploy command from the Claude Console's **Connect storage** dialog, without changes. The template refuses every stack name but one, built from a 20-character value already in the command: `anthropic-storage-<RoleDigest>`.